A shell script that drafts release announcements for a mobile game gets HTTP 500 from the Claude API several days in a row. The developer has trimmed and reworded the prompt without effect and isn't sure whether to keep resending.

A 500 with the type `api_error` reports an unexpected error internal to Anthropic's systems. Before resending, look at the response's `x-should-retry` header. If its value is `false`, don't retry. The SDK follows this header automatically, but a script that makes its own HTTP calls has to read it, and should also use backoff and a retry limit.

Because the error persists, the next step is to contact support with the request ID, found in the `request_id` field of the error body.

The error type needs a look as well. A 500 whose type is `timeout_error` is a timeout, and long-running Messages API requests should then use streaming.